Migma, the email marketing plugin for Claude, begins with the user's brand. It reads the company's website and builds what it calls "Brand DNA", which consists of the logo, colors, fonts and tone of voice. Users can also save lasting facts such as products, offers and policies. Every new email then starts from that saved knowledge.